Prerequisites & Setup is a required part of an Anthropic Cookbook under the cookbook-audit skill in anthropics/claude-cookbooks. It must cover Required Knowledge (the technical skills needed), Required Tools (Python version and API keys with links), Recommended background that is optional but helpful, and a step-by-step Setup with explanations. The setup uses `%%capture` for pip installs, calls `dotenv.load_dotenv()` rather than `os.environ`, and defines a `MODEL` constant at the top.

```python
import dotenv

dotenv.load_dotenv()
MODEL = "claude-sonnet-5-5"
```